To authenticate Claude API requests with only an authentication token under API version `2026-10-21`, make the token the client's single credential. Relying on the environment can miss: if nothing is passed in code while `ANTHROPIC_API_KEY` and `ANTHROPIC_AUTH_TOKEN` both have values, the client picks the API key. The token travels in `Authorization`, so dropping that header would discard it. In the Python, TypeScript, Go, PHP and Ruby SDKs, the right migration for token-only code that removed `X-Api-Key` is to delete it outright.